**Q: Users tell me vague, tangled things about what they want, and I struggle to turn that into something an AI can work from. Does Anthropic teach a method for this?**

Yes, it's called the Description Chain, and it is taught in the Claude Academy course AI Fluency for Builders. The Description Chain is a method for translating a messy user need into a precise instruction that AI can act on. You'll find it in the two-lesson module "The 4D framework for builders," which applies Delegation and Description, two of the course's four competencies alongside Discernment and Diligence, to real builder tasks.